The CMEK whitepaper is Anthropic's document for the cryptographic standards, such as FIPS, that relate to customer-managed encryption keys (CMEK). CMEK is the feature in which your own key wraps the data keys Anthropic uses to encrypt stored data. The whitepaper is available in Anthropic's Trust Center at https://trust.anthropic.com/resources.